**Q: We're taking our receiver down for maintenance tonight. Can I pause our Claude API organization webhook so the events queue up until we're back?**

You can stop deliveries, but nothing queues. Send this body to `POST /v1/organizations/webhooks/{webhook_endpoint_id}`:

```json
{"state": "disabled"}
```

While the endpoint is disabled, deliveries stop, and any event that happens during that time is never delivered. Setting `state` back to `"enabled"` resumes deliveries without bringing back the events from the gap, so plan for missing them.

Include the header `anthropic-beta: webhooks-2026-10-07`, since organization webhook endpoints are in beta and the call returns `404` without it. The feature has to be turned on for your organization by Anthropic and isn't available with HIPAA readiness enabled.